`user.message` is the event type that carries a user's text to a Claude Managed Agents session. In Python it is passed inside the `events` list of `client.beta.sessions.events.send`, together with the `session_id` of the target session. The event's `content` is itself a list of blocks, and a block of type `text` holds the wording. Open the session's event stream first, since it delivers only later events.

```python
client.beta.sessions.events.send(
    session_id=session.id,
    events=[
        {
            "type": "user.message",
            "content": [{"type": "text", "text": "Review the auth module"}],
        }
    ],
)
```